Two questions help before writing Bundle calls against the Claude Tag API, the beta for Claude Enterprise organizations only. Are the instructions meant for a single Slack channel or workspace? If so, changing Claude Tag settings is the route, in place of a Bundle (a named set of access with optional instructions for Claude). Does the team already run Terraform? In that case, it can manage Claude Tag with Terraform.